Does a Claude API workload give up its prompt-caching savings when it moves to asynchronous submission? It does not, because the two price reductions stack. Consider a backfill whose requests share a long cached prefix: the tokens written to the cache and the tokens read from it are both halved along with all the other tokens. That half-price treatment of cache reads and writes is part of batch processing's 50% discount. Hits on the cache are only best-effort when batched requests run concurrently, so some of the expected reads may not occur.